When an application has more than one index, user queries can be routed to different indices. In the LlamaIndex data framework, the tool for that routing is `RouterQueryEngine`. The Claude Cookbooks repository, `anthropics/claude-cookbooks`, includes a notebook on using it among its cookbooks for Anthropic and LlamaIndex: look in the `third_party/LlamaIndex` folder for the file called `Router_Query_Engine.ipynb`.